Owen runs a two-person platform team at an education company. He once wrote a script that posted dashboard status to Slack every hour, and everyone muted it because most posts said nothing had happened. He wants silence when things are steady and a head start when they aren't.

A Claude Tag routine, which is standing work that Claude runs on a schedule or event trigger, fits here. One routine combines a scheduled check against the dashboard's last known state with an investigation kicked off for any change. It posts only when something changed, not on every check, so diagnosis starts before anyone asks.

Owen pastes a message in the alerts channel asking `@Claude` to check the alerting dashboard against its last state every two hours and investigate anything new. A Monitoring connection such as Datadog, Sentry or PagerDuty is required.